A PHP application that wants to handle Claude's reply piece by piece as it arrives requests a stream and loops over its events. With the `anthropic-ai/sdk` package (v0.5.0+ for named parameters), the request goes through `createStream` on `$client->messages`, and the value it returns is iterated with `foreach ($stream as $event)`.

```php
$stream = $client->messages->createStream(
    model: 'claude-opus-5-6',
    maxTokens: 64000,
    messages: [['role' => 'user', 'content' => 'Write a haiku']],
);
foreach ($stream as $event) {
    // each $event is one streaming event
}
```